At a print shop, Claude drives a desktop order system. In one reply it asked to click the quantity field and then type "250". The click failed, the developer's code carried on, and the digits landed in the customer name box.

With the computer use tool on Claude Platform (`computer_toolset_20260801`), Claude often returns several `tool_use` blocks in one turn, which is called a batch action. The application should run them in order and stop executing after the first failure. The reason is that Claude planned the later actions assuming that the earlier ones succeeded, so typing after a failed click acts on a screen state Claude did not expect.

The developer therefore runs blocks sequentially and reports the failed one with `is_error: true`. The remaining blocks are not run, though each still gets an error result reading "Not executed: an earlier computer action in this turn failed."